**Getting a typed Person object out of a streamed Claude reply in PHP**

*Question:* So I've got a `Person` class that's a `StructuredOutputModel`, and I'd like to stream the response from Claude yet still finish with a proper `Person`. My plan is to accumulate everything, then call `parsedOutput()`. Sound right?

*Answer:* The last step needs changing. In the Anthropic PHP SDK, `parsedOutput()` is `null` on a message built by `MessageAccumulator`, the class that assembles stream events into the final message. Build the object from the message's text block instead. With that block in `$block`, decode its JSON into an array and hand it to `fromArray`:

```php
$person = Person::fromArray(json_decode($block->text, true));
```

The `true` argument makes PHP's `json_decode` return an array. Run this after `$accumulator->isComplete()` has confirmed that the stream didn't end early and `$accumulator->message()` has given you the message.